**Why would Anthropic's own key still be involved after we supply ours?**

*I keep seeing the phrase "under Anthropic's key" in discussions of Claude CMEK. I thought the whole point was that ours takes over.*

Yours takes over for part of the stored data. A customer-managed encryption key (CMEK), created and controlled in your own cloud key service, encrypts certain data at rest, and other data can remain encrypted under Anthropic's key. Where the line falls isn't universal: the product you use, such as Claude Platform or Claude Enterprise, decides what your key encrypts and what stays with Anthropic's. Check the coverage for your specific product before attaching, since an attached key can't be removed or replaced afterward.